**Q: I installed ripgrep and set `USE_BUILTIN_RIPGREP` to `0`. How can I tell whether Claude Code is really using my copy now?**

Run the diagnostic command from your terminal:

```bash
claude doctor
```

Find the Search line in the output. If the switch took effect, that line shows the path of your system `ripgrep`. If it reads `OK (bundled)`, Claude Code is still using the `ripgrep` binary that ships with it.

In that case, check that the package is installed and that `USE_BUILTIN_RIPGREP` is set to `0` in one of the two supported places: your shell environment or the `env` block of `settings.json`.